Source attribution in the `/demand-received` skill, part of the litigation-legal plugin in Anthropic's claude-for-legal repository, means tagging every citation in a demand-letter triage with its origin. Citations from a legal research connector get `[Westlaw]`, `[CourtListener]`, `[Trellis]`, `[Descrybe]` or the MCP tool name. Web results get `[web search — verify]`, citations recalled from training data get `[model knowledge — verify]`, and those supplied in the demand itself get `[user provided]`. The skill warns that citations tagged `verify` carry higher fabrication risk and should be checked first, and it tells Claude never to strip or collapse the tags.